`commonroom_update_object` is the Common Room MCP tool that the roi-attribution skill uses to add organizations to a segment it has just created for attributed accounts. Each call takes up to 100 organizations. A list of 250 organizations, for example, would need three calls. The segment itself comes from `commonroom_create_segment` with `entityType` `organization` and no filter. The skill belongs to Common Room's partner-built plugin in Anthropic's knowledge-work-plugins repository.